**Q: I'm writing an internal admin tool for our agents in Claude Managed Agents. Which operations should it expose? I've pencilled in create and update so far.**

Add two more. The lifecycle of an agent in Claude Managed Agents covers four operations: create, update, list-versions and archive.

List-versions is the one people tend to overlook when sketching a tool like this. An agent has versions that can be listed, so a version history view is a natural fit for your admin screen. Archive is the remaining lifecycle operation and deserves its own action in the interface.

The parameters for these operations are described on the Agent Setup page of the Managed Agents docs on platform.claude.com. Check it before designing the forms.